Once an NVIDIA OpenShell sandbox has started, part of its policy is fixed. Someone running the Claude Managed Agents quickstart from anthropics/claude-quickstarts can adjust a live sandbox's network rules, but OpenShell offers no command for altering three other policy blocks after start, so edits to them in `policy.yaml` only take effect in the sandboxes of new sessions. The three fixed blocks are `filesystem_policy`, `landlock` and `process`.